**Q: I've managed Claude Code settings for a while and want Cowork locked down further. Adding `requireCoworkFullVmSandbox` should stack on top of my existing rules, correct?**

It doesn't stack. When the Claude Desktop policy sets `requireCoworkFullVmSandbox` to `true`, Claude Code runs inside Cowork's virtual machine, and there it doesn't read the computer's managed settings. Keys such as `permissions.deny`, `allowedProviders` and `allowManagedMcpServersOnly` then stop applying to Cowork (local mode).

The single exception is `cleanupPeriodDays`, the number of days after which Claude Desktop deletes inactive Cowork tasks when the HIPAA configuration is applied. Claude Desktop reads that key itself, so it still applies. If your organization relies on Claude Code's managed settings to control Cowork, leave `requireCoworkFullVmSandbox` out of the Claude Desktop policy.